When a service fails, for example a payments service that is returning 503s, a team has to judge the severity, send communications, keep a timeline and write a postmortem after resolution. One slash command walks through that work in the order triage, communicate, mitigate, write postmortem. It belongs to the engineering plugin in Anthropic's `anthropics/knowledge-work-plugins` repository and is invoked as `/incident`.